A small-business owner has been handed a sixty-page lease for a second shop location. She wants a short summary of the terms, but she doesn't trust a summary that she can't trace back to the wording of the document itself.

CREparser Lease Abstraction addresses this. It is a connector listed in the Claude marketplace, and it can be added to Claude with the "Add to Claude" button on its listing. It produces a lease abstract, which is a condensed statement of a lease's terms, and its listing describes the result as "Lease abstracts with every term linked to its highlighted clause." Because each term in the abstract points to a highlighted clause, the owner can read a line about rent or renewal and then go to the lease language behind it. To get the abstract, she adds the connector to Claude and attaches the lease.